Before a vacation, a holiday or a few hours away, a GoHighLevel user may need those times made unbookable. Plans can shift afterwards, so the closed period may have to be adjusted or lifted. In the Appointment Booking for GoHighLevel plugin, listed in the Claude marketplace, one skill sets, changes and removes such blocks once approval is given. That skill is `block-time-off`.